# Troubleshooting long-running sessions (TypeScript Agent SDK)

Each fix below is a method on the `Query` object that `query()` returns.

## Permission requests stopped arriving after a disconnect

After a transport gap, such as reattaching to a session, call `reinitialize()`. It sends the `initialize` control request to the running CLI again, so pending permission requests reach your `canUseTool` callback once more. It also returns a fresh result in place of the cached one from the first connection. Claude Code v2.1.195 or later is required.

## The same permission request shows up twice

This is expected after `reinitialize()`: a request whose response was lost is dispatched again. Write `canUseTool` so that it is idempotent per request ID.

## An MCP server's tools are unavailable

Start with `mcpServerStatus()`, which returns the status of connected servers as `McpServerStatus[]`. Reconnect a server with `reconnectMcpServer(serverName)`. If it was disabled through `toggleMcpServer(serverName, false)`, it was disconnected and its tools were removed, so pass `true` to enable it.

## The wrong server of two with one name responds

When a name also appears in `.mcp.json`, `~/.claude.json` or a similar settings file, both methods prefer the server set through `mcpServers` or `setMcpServers()`. That preference applies on Claude Code v2.1.257 or later, so check the version.

## The command menu is stale

Call `supportedCommands()` again. Its list reflects mid-session command changes from Agent SDK v0.3.216. The related lookups are `supportedModels()`, `supportedAgents()` (subagents as `AgentInfo[]`), `accountInfo()` and `initializationResult()`, which covers commands, models, account info and output style configuration together.

## Edit fails with `File has not been read yet`

If your application dropped an earlier `Read` result from the context, `seedReadState(path, mtime)` marks the file as already read. It needs TypeScript SDK v0.2.83 or later, and Claude Code skips the mark if the file changed after `mtime`.